**Text length limits on the Word path of `k12-lesson-differentiation`**

The Word path is the route by which the `k12-lesson-differentiation` skill (anthropics/k12-teacher-skills) has a bundled renderer turn `differentiation.json` into documents block by block. On this path a `paragraph` or `labeled` block holds at most 3 sentences. An aside that runs longer than one sentence becomes its own `callout` block. The academic standard is quoted once, in the target-standard callout pulled from the `shared` content registry.